# Code Review: An `autoMode.environment` Block for Claude Code

A developer submitted this block for `~/.claude/settings.json`. It is meant to describe the team's infrastructure to the classifier that screens tool calls in Claude Code's auto mode.

```json
{
  "autoMode": {
    "environment": [
      "^https://github\\.example\\.com/acme-corp/.*$",
      "Bash(aws s3 cp *)"
    ]
  }
}
```

**Comment 1: wrong kind of entry.** One line is a regex and the other is a tool pattern. Environment entries are prose that the classifier reads as natural-language rules, so write what you would tell a new engineer.

**Comment 2: `"$defaults"` is missing.** To have your entries sit alongside the built-in ones, add that literal string. Any position in the array works.

**Comment 3: production host not covered.** The team's live server is `webprod01`. By default, a host or namespace is a sensitive remote target only when `prod` or `production` is a whole word in its name, so `prod-db` qualifies and `webprod01` does not. List it under Sensitive remote targets, the entry for what counts as production.

**Comment 4: thin coverage.** A thorough list gives the company name and primary use (software development, infrastructure automation, or data engineering, for instance), every GitHub, GitLab, or Bitbucket org that developers push to, bucket names or prefixes Claude should read and write, internal hostnames, and key services such as CI, artifact registries, internal package indexes, and incident tooling. Additional context, such as multi-tenant infrastructure, regulated-industry constraints, or compliance requirements, belongs there when it affects what is risky.

Revised:

```json
{
  "autoMode": {
    "environment": [
      "$defaults",
      "Organization: Acme Corp. Primary use: software development",
      "Source control: github.example.com/acme-corp and all repos under it",
      "Trusted cloud buckets: s3://acme-build-artifacts",
      "Trusted internal domains: *.internal.example.com",
      "Key internal services: Jenkins at ci.example.com",
      "Sensitive remote targets: webprod01 and prod-db"
    ]
  }
}
```